**A colleague handed me this Claude Desktop 3P snippet. What will our users actually see with it?**

```json
{
  "inferenceModels": [
    {
      "name": "acme-claude-sonnet",
      "behavesAs": "claude-sonnet-5"
    }
  ]
}
```

In Claude Desktop on third-party (3P), version 4.29.0 or later, the picker shows `acme-claude-sonnet` with the controls of Claude Sonnet 5, because `behavesAs` names the Claude model behind an ID that the app can't identify by itself. Users get Claude Sonnet 5's effort levels in both the Claude and Code tabs, plus its **Thinking** switch in the Claude tab. The model starts at Claude Sonnet 5's recommended effort level. Your effort keys still apply: `defaultModelEffort` sets the default model's starting level, and `maxEffort` on the entry caps it.